**I've maintained GPL code for years but never seen the "proxy" option used. My understanding is that once the proxy accepts a version, that can't be taken back from licensees. Correct?**

Yes, that matches section 14 of the GNU General Public License v3.0 (GPLv3). A program may specify that a proxy can decide which future versions of the GNU General Public License can be used. If it does, the proxy's public statement of acceptance of a version "permanently authorizes you to choose that version for the Program." Two conditions matter: the program itself must specify that a proxy has this role, and the acceptance must be a public statement. You can read the clause in the GPLv3 text that the anthropics/skills repository carries in THIRD_PARTY_NOTICES.md, where it applies to FFmpeg 7.0.2.